# Division of labor: raw HTTP, SDK or `ant` CLI for Claude Enterprise user management

The Admin API's user-management endpoints for Claude Enterprise can be called three ways. They differ in which chores remain with the caller.

| Chore | Raw HTTP (cURL) | SDK | `ant` CLI |
| --- | --- | --- | --- |
| Admin API key | Sent by you in `x-api-key` | Sent for you | Sent for you |
| `anthropic-version` header | Sent by you on every request | Sent for you | Sent for you |
| Meaning of the limit on member and invite lists | Page size | Page size | Total results |
| Meaning of the limit on group and role lists | Follow the cursor yourself | Page size | Page size |

**Headers.** No request is exempt from `anthropic-version`, including the second and later pages of a listing. Tooling only hides the header.

**Paging by hand.** A raw client needs two loops. For members and invites, it sends `limit` (20 when omitted, never above 1,000) and at most one of `before_id` or `after_id`, takes its position from the `first_id` and `last_id` response fields, and quits once `has_more` comes back `false`. For groups and custom roles, it copies `next_page` into the `page` parameter of the following request. That cursor is opaque, so it is passed along without modification, and a `null` value ends the loop.

**Paging in the SDK.** Iterating over results pulls further pages automatically. A `limit` of 50 therefore controls how many records arrive per request, not how many the loop sees.

**Paging in the CLI.** `--limit 50` on a member list stops at 50 results in total. On a group list it asks for pages of 50.

For a quick look at a few recent members, the CLI's total fits. For a complete roster inside a program, SDK iteration removes both loops.